Returning an organization-owned Plugin to its marketplace's default installation setting, while keeping every RBAC Group's own setting for that Plugin, takes one request in the Plugins API for Claude Enterprise organizations. The request is a DELETE to `/v1/organizations/plugins/{plugin_id}/installation_settings/{target}` with the literal `organization` as `target`. Only the organization-wide setting goes away, so group-level settings survive the call. The endpoint that does this is Remove Plugin Installation Setting.